**One raw HTTP client, one Python service, two recipes**

An insurance brokerage drafts policy summaries from two codebases: a script that writes its own JSON and a service built on the Python SDK. Both reuse a large cached prompt, and both continue summaries that stop early.

On Claude Models on Google Cloud (Google managed), pairing prompt caching with Resumable Messages (beta, continuing a paused turn with a resumption token) calls for one of two approaches, depending on the client.

| Client | What to do |
|---|---|
| Python, Go, Java, or PHP SDK | Send one unchanged `max_tokens` value for the entire turn |
| Anything else | Put `messages` before `resumption` and every other top-level field that changes during the turn |

The script takes the second row, in every request body. The Python service takes the first row in place of ordering fields.